# How to Send a Local PNG to Claude with the Python SDK

A picture stored on disk reaches the Claude Messages API as base64 text inside the request. These steps use the `anthropic` Python package and `claude-opus-5-6`.

**1. Read the file as bytes and encode it.** Open the image in binary mode (`"rb"`), pass the bytes to `base64.standard_b64encode`, and call `.decode("utf-8")` so that the result is a string.

**2. Build the image block.** The block's own type is `"image"`. Its `source` object holds three keys: `"type": "base64"`, the `media_type` (`"image/png"` for a PNG), and `data`, the encoded string from step 1.

**3. Add the question.** Make the user message's `content` a list, and place a text block in it with the image block. The SDK examples order them with the image ahead of the text.

```python
import base64
import anthropic

client = anthropic.Anthropic()

with open("image.png", "rb") as f:
    image_data = base64.standard_b64encode(f.read()).decode("utf-8")

response = client.messages.create(
    model="claude-opus-5-6",
    max_tokens=16000,
    messages=[{
        "role": "user",
        "content": [
            {
                "type": "image",
                "source": {
                    "type": "base64",
                    "media_type": "image/png",
                    "data": image_data
                }
            },
            {"type": "text", "text": "What's in this image?"}
        ]
    }]
)

for block in response.content:
    if block.type == "text":
        print(block.text)
```

**4. Read the answer.** `response.content` is a list of blocks of different kinds, so the loop checks `.type` before it reads `.text`.